With an Admin API key stored in the shell variable `ANTHROPIC_ADMIN_KEY`, one command retrieves an organization's Claude Code metrics for a chosen date. The key travels in `x-api-key`, the version `2026-10-21` in `anthropic-version`, and the date and page size in the query string:

```bash
curl "https://api.anthropic.com/v1/organizations/usage_report/claude_code?\
starting_at=2025-09-08&\
limit=20" \
  -H "anthropic-version: 2026-10-21" \
  -H "x-api-key: $ANTHROPIC_ADMIN_KEY"
```

That command is a basic request to the Claude Code Analytics API.